# Prompt critique: telling a Managed Agents agent when to start a run

This critique concerns an agent in Claude Managed Agents that maintains a company's API documentation. It runs on the Claude API with the beta `multiagent_20261001` type, which Amazon Bedrock doesn't offer.

**Draft system prompt:**

```text
You maintain our API docs. You have helpers available.
```

**Problem.** "Helpers" blurs three distinct approaches. Subagents take tasks that the agent delegates. A dynamic workflow is a program the agent writes to run many agents in the background and combine their results. An advisor model takes over no work and offers guidance while the agent continues on its own. The developer controls which of these are available, but the agent picks the moment to use one, and the system prompt is where you tell it when a workflow run is appropriate.

**Revised system prompt:**

```text
You maintain our API docs. Use a workflow run when a request covers many
pages, such as auditing every endpoint page, migrating examples to a new
version, or cross-checking the docs against the changelog.
Handle single-page edits yourself.
```

The revision names jobs of the kind workflows suit: many pieces, parallel work, and long tasks that should finish sooner. Deep research is another example.

**Settings the prompt doesn't replace.**

- *Which agents run.* A workflow either defines its own agents or chooses from a list you give it. You can also restrict the agent to agents you list.
- *How much it costs.* All agents in a run use tokens. A session budget caps the session's spend, runs included. Enter the amount in cents: "500" is $5.
- *How you watch it.* You follow a run by its phases.